Someone learning to build apps that run inside the Zoom client can begin with the simplest and most current sample, `zoomapps-sample-js`. To then see In-Client OAuth, Guest Mode and Collaborate in one comprehensive codebase, the next stop is `zoomapps-advancedsample-react`. After that, the choice depends on the feature needed, with specialized samples for Layers, Serverless and Camera Mode. This ordering is the learning path given by the zoom-apps-sdk skill of the Zoom plugin in the anthropics/knowledge-work-plugins repository.